A market researcher wants Claude to look up this week's competitor announcements online. Her company runs Claude Desktop on 3P, the desktop app configured for a third-party inference provider, on the standard Amazon Bedrock provider, where server-side Web Search isn't available to her. She asks IT whether moving to Amazon Bedrock Mantle would fix that, since Mantle is Bedrock's Anthropic-native API surface.

It would not. Server-side Web Search is not supported with the Bedrock Mantle provider, just as it is not supported with the standard Amazon Bedrock provider. Mantle differs in other ways: it speaks the Anthropic Messages API directly and authenticates with a bearer token in place of the AWS SigV4 credential chain. IT can choose between the two providers on authentication needs, because server-side Web Search is missing from both.